Because `GET /v1/organizations/plugin_marketplaces` in the Claude API returns a Claude Enterprise organization's own plugin marketplaces alongside members' personal ones, a caller may need to pick out those that the organization owns. They are marked by a nested object with `"type": "organization"`, written in full as `"owner": {"type": "organization"}`. That object is the `owner` field of each plugin marketplace in the List Plugin Marketplaces response. Access to the Plugins API does not extend to Claude Platform (Claude Console) organizations, nor to organizations with HIPAA readiness enabled.